**What passing `tools` builds behind the scenes**

The `tools` parameter causes the Claude API to construct a special system prompt out of your tool definitions, the tool configuration, and any system prompt you supplied. Its purpose is to instruct the model to use the specified tools and to give the context they need. The template:

```text
In this environment you have access to a set of tools you can use to answer the user's question.
{{ FORMATTING INSTRUCTIONS }}
String and scalar parameters should be specified as is, while lists and objects should use JSON format. Note that spaces for string values are not stripped. The output is not expected to be valid XML and is parsed with regular expressions.
Here are the functions available in JSONSchema format:
{{ TOOL DEFINITIONS IN JSON SCHEMA }}
{{ USER SYSTEM PROMPT }}
{{ TOOL CONFIGURATION }}
```